Mei's organization hands out short-lived tokens and not long-lived API keys. Setting up the Claude apps gateway, she is about to paste such a token into the `api_key` field and hope it works.

A `provider: anthropic` upstream offers a separate field for her case, and the two forms send different headers. `api_key` sends `x-api-key`, whereas `oauth_token` sends `Authorization: Bearer`. The bearer form is the one intended for orgs that issue short-lived tokens:

```yaml
upstreams:
  - provider: anthropic
    auth:
      oauth_token: ${file:/var/run/secrets/anthropic-oauth-token}
```

There is an operational catch. The gateway reads the `oauth_token` bearer once, at startup, so dropping a new token into the file isn't enough. To refresh it, Mei must remount the secret and restart the gateway. If she wants automatic refresh, Workload Identity Federation on the same provider type supplies it.